Endpoints, parameters, and behavior that may change are a risk to weigh before letting users sign in or pay for usage with their Claude account. These features might not suit production use, because they come from prerelease software. That software is Claude Platform OAuth, classed as a Beta Service and governed by the Service Specific Terms along with the developer's Anthropic agreement (the Commercial Terms of Service, for example).